# How to run your first message sweep in Claude Cowork

These steps set up Claude Cowork to collect your unread Slack, Microsoft Teams and Gmail messages and draft the replies you owe.

1. **Add your connectors.** A connector gives Claude direct access to one tool, so add one for every tool you want swept. Permissions and access stay under your control.

2. **Decide whether you want a working folder.** Nearly all of the work happens through connectors, so a folder is optional. To keep each day's result as a file you can search later, give Claude access to a notes folder in the Claude desktop app, for example `Notes / Inbox-Sweeps`, where a sweep is saved under a name like `sweep-2026-04-24.md`. With no folder, the sweep remains in the chat.

3. **Create a project if this will be a daily habit.** The project keeps your channel list and reply preferences attached.

4. **Send the prompt.**

```text
Sweep my unread Slack DMs and mentions, Teams activity feed, and Gmail inbox from the last 24 hours. Group everything by topic, not by app. For each topic, tell me whether it needs a reply from me, needs reading, or is just FYI. Draft a reply for everything in the first bucket and keep each to three sentences or fewer.
```

5. **Improve the drafts.** Two adjustments help. Place an example you like in the working folder, and Claude matches its structure and voice. Append "flag anything you're not confident about" to the prompt, and Claude marks the spots you should check first when you review.